**Work that belongs in the main Claude Code conversation**

A quick fix or a narrow question is too small to repay the overhead of delegation. Tightly coupled changes to one file risk conflicts if two agents make them simultaneously. A chain in which step two needs all of step one's output, and step three needs both, is usually handled more cleanly by one session. For all three situations, Anthropic's guide to Claude Code subagents recommends keeping the work in the main conversation rather than using subagents.